# Four Wrong Guesses About MCP Agents in Go, Corrected

Developers new to Claude Managed Agents (beta) often guess how an MCP (Model Context Protocol) server is connected. These guesses are wrong for the Go SDK.

**"One call sets everything up."** The connection is split across two calls. `client.Beta.Agents.New` declares the server and its toolset. `client.Beta.Sessions.New` then attaches the vault or vaults with credentials for that server's URL. The agent is persistent, so the first call runs once in setup and its ID is reused.

**"The token goes next to the server URL."** A server entry on the agent carries no auth. Secrets are kept in a vault, a credential store that sits outside the agent definition and reaches the session through `VaultIDs`.

**"An agent uses either the agent toolset or MCP tools."** It can have both. `Tools` is a slice of the union `anthropic.BetaAgentNewParamsToolUnion`, and each element picks its own variant:

```go
Tools: []anthropic.BetaAgentNewParamsToolUnion{
    {OfAgentToolset20260401: toolset},
    {OfMCPToolset: &anthropic.BetaManagedAgentsMCPToolsetParams{
        MCPServerName: "github",
    }},
},
```

Here `toolset` is a `*anthropic.BetaManagedAgentsAgentToolset20260401Params` built beforehand, and `"github"` is the name of a server that the agent declares.

**"Async tools are enabled with a boolean."** `AsyncTools` is a field of session creation, and it takes a union:

```go
AsyncTools: anthropic.BetaManagedAgentsSessionAsyncToolsParamsUnion{
    OfEnabled: &anthropic.BetaManagedAgentsSessionAsyncToolsEnabledParams{},
},
```

The struct behind `OfEnabled` stays empty. Choosing that variant is what enables async tools for the session being created.